Twenty minutes after clicking "Create report," an operations Admin at a publishing house is refreshing her browser and wondering whether to submit her analysis of the editors' Claude usage a second time. She needs it for a meeting tomorrow.

The wait is normal. Smart reports on Claude Enterprise, which analyze a sample of a team's session transcripts, usually take a few hours to generate, and they can take longer at busy times. She will get an email when the report is ready, and reports also appear in the "Smart reports" list in **Analytics > Smart reports** (claude.ai/analytics/insights).

Submitting a duplicate would use up part of her allowance. Each organization can run up to 10 reports per month at no charge, and reports that are queued or in progress count toward that limit. Reports that fail don't count.